Someone building a homework portal assistant is writing the handler for the moment Claude attaches a PDF to a submission form, and needs to know which fields to parse.

With the browser use tool (`browser_toolset_20260801`), attachments go through the `file_upload` member, an operation that is off by default and enabled through `configs`. Claude's call arrives as a `tool_use` block:

```json
{
  "type": "tool_use",
  "id": "toolu_01N7gVzFEfZjLjgsYwnrPgrF",
  "name": "file_upload",
  "toolset_name": "browser",
  "input": {
    "target": { "type": "ref", "ref": "ref_12" },
    "paths": ["/home/user/uploads/summary.pdf"],
    "tab_id": "tab-2"
  }
}
```

`toolset_name` marks it as a browser call and `name` selects the operation. Inside `input`, `target` references the file-input element, `paths` lists files on the filesystem of the machine executing the call, and the optional `tab_id` names the tab. The handler checks each path against its allowlisted upload directory before setting the files on `ref_12`.